Anika, a web developer, has just rebuilt the checkout for a cosmetics store. The marketing team asks her to confirm that the site's actions are still being reported to Meta correctly, from both the browser and the server.

Meta Ads Skills by PaidSync.ai, a plugin on the Claude marketplace, includes `meta-pixel-capi-check`, which checks a Meta pixel and Conversions API setup. The skill looks at whether each key event is received. It sets browser counts against server counts, which is the comparison Anika was asked about. It also checks deduplication keys, the values used to recognise duplicate events, along with event match quality and Meta's own fixes. The plugin can work from Ads Manager exports or live through its bundled PaidSync connector, and PaidSync.ai's listing says the skills ask for approval before any change.